Owen manages an after-school tutoring program and keeps postponing any charts. His spreadsheet covers only three quarters, a few cells are blank, and he feels he should wait for a better tracking system.

He can begin with Claude now. The approach is to start with the data available today, see what patterns emerge, and then build on that foundation.

Owen uploads his file as XLSX or CSV, with time periods, program names and the measurements his stakeholders care about. Claude identifies missing values, inconsistent formats and outliers, and suggests fixes before creating visualizations. More complete data does yield richer analysis and visuals, so he can add to the file over time. For a working Excel dashboard, code execution and file creation must be enabled in settings.